A product manager at a tenant-services nonprofit is drafting the launch checklist for a tool that uses Claude to shorten rental agreements for volunteers. The list covers prompts, examples and test scores. A volunteer asks what happens when someone reads only the short version and never opens the agreement, and nobody has discussed it.

One item is missing from the checklist. The Claude Cookbook guide "Summarization with Claude" (August 2024) includes among its best practices considering the ethical implications and limitations of AI-generated summaries. The limitations are real by the guide's own account: summary quality is subjective, results are not benchmarked against 100% accuracy, and metrics such as ROUGE scores have limits in capturing factual accuracy. The manager should add a review step before launch in which the team discusses who will read the summaries, what they will do with them, and what an omission would mean.